File expiration in the Claude Files API comes with a warning: it is not a guaranteed-deletion control. Setting `expires_in_seconds` at upload determines when the file expires, and messages that reference it fail from then on. Anyone who intends to rely on expiry for data handling should first read "File expiration" at `https://platform.claude.com/docs/en/build-with-claude/files.md`.